`Blocked: Write operations not allowed. Use SELECT queries only.` is the message the Claude Code `db-reader` subagent sees when one of its commands is rejected. It appears when the command contains a SQL write keyword listed in the validation script: INSERT, UPDATE, DELETE, DROP, CREATE, ALTER, TRUNCATE, REPLACE or MERGE. In that case Claude Code blocks the command. Writes without those keywords do not trigger it, so use a read-only database user.